Grace, a frontend developer, ran a skill that renamed CSS classes across dozens of files while she kept chatting with Claude about one component. She dislikes the outcome and runs `/rewind`, but most of the renamed files stay changed.

Her skill uses `context: fork`, which runs it in a separate subagent, and it ran in the background. In Claude Code, a forked skill running in the background applies its edits outside the session's checkpoints, which `/rewind` relies on. After such a run, `/rewind` restores only the files Claude had already edited in the conversation. The component file Claude had touched earlier came back; the skill's edits to every other file remained.

To undo those remaining changes, Grace uses git to revert them. Committing before invoking the skill gives her a clean state to return to.